The `cold-start-interview` skill of Anthropic's product-legal plugin (anthropics/claude-for-legal) uses Jira as its example of telling a user how to connect a missing connector. In Claude Cowork the path is Settings → Connectors → Add → Jira → sign in. In Claude Code the user adds the Jira MCP to their config or uses `/mcp`. The plugin works without Jira, with the user pasting PRDs and review docs directly, but connecting it lets the launch-watcher agent pull tickets automatically.